Two settings are present in every effective organization settings response from the Claude Compliance API: HIPAA compliance and Access Transparency. They appear even though the endpoint, `GET /v1/compliance/organizations/{organization_id}/settings`, generally omits settings that administrators cannot change. Whether Access Transparency covers the entire organization is reported under the name `access_transparency_enabled`. Individual workspaces may have Access Transparency turned on while that organization-wide flag reads false.